**Q: My understanding is that the research-agent pdf skill turns pages into images whether or not the form has fillable fields. Have I got that right?**

Yes, both workflows in the skill's FORMS.md (research-agent demo, anthropics/claude-agent-sdk-demos) use the same script, run from the directory that holds FORMS.md:

```
python scripts/convert_pdf_to_images.py <file.pdf> <output_directory>
```

It converts the PDF to PNG format, creating one image for each page. The reason for looking at the images differs by workflow. With fillable fields, Claude is told to analyze them to determine the purpose of each extracted field. Without fillable fields, Claude is told to examine them to identify every area where data should be entered and to determine bounding boxes for those areas.